**Choosing menu options without arrow keys in Claude Code**

Answering a permission prompt or setting `/effort` by typing a number and pressing Enter is how menus work in Claude Code's screen reader mode. Arrow-key menus and the `/effort` slider turn into numbered lists, with each option announced on its own line. If your number isn't listed, you hear the valid range and get another try. Some prompts end with `or Escape to cancel`, and those menus can be dismissed with Escape. After the options comes a `Select with numbers` prompt stating the range.